**Q: When a sandboxed command in Claude Code can't write a file, I just add the path to the allow list, right?**

Only in one of three cases. With Bash sandboxing on, a blocked write shows `Read-only file system`, `Device or resource busy`, or `Operation not permitted`. Find the path the command tried to write to, then pick the matching fix:

1. **A hidden credential folder**, such as `~/.aws`: run the command outside Claude Code.
2. **Some other folder outside the writable folders**: add it to the `sandbox.filesystem.allowWrite` list. On Linux and WSL2, also make sure that the folder exists.
3. **A protected path**, such as `.git/config`: edit that file outside Claude Code.

So `allowWrite` is the answer for ordinary folders, while credential folders and protected paths are handled outside Claude Code.